**Q: I have three really solid peers and three that are kind of a stretch. More companies should give better statistics, so I keep all six, right?**

Not according to the comps-analysis skill in Anthropic's financial-services repository. Its rule for comparable company analyses is that, when in doubt, you exclude the company. In the skill's words: "Better to have 3 perfect comps than 6 questionable ones." A "comp" here is a peer company used for comparison. If your three stretch candidates raise doubts, for example because their business models are materially different or they are conglomerates set beside pure-play companies, the skill's advice is to leave them out and keep the three strong peers.